Ethan, a student joining an open-source project, clones the repository on Windows. The project's check, written in Bash syntax, fails on his machine, and Claude Code blocks his tool calls with an error saying Git Bash wasn't found.

That check is a shell-form command hook, one whose command Claude Code runs through a shell. On Windows without Git Bash, a shell-form hook with no `shell` field runs in PowerShell, where commands written for Bash can fail.

The fix is to give Claude Code access to Git Bash. Ethan installs Git for Windows from https://git-scm.com/downloads/win. If Git Bash were already installed in a place where Claude Code doesn't find it, he would set `CLAUDE_CODE_GIT_BASH_PATH` instead. After either fix, he starts a new Claude Code session.